A tech lead at an insurer has already mapped a claims system and extracted its business rules. When Claude opens an old file later on, she wants those findings in front of it without pasting them in.

X-ray reads do this. They are part of the code-modernization plugin's live pane for Claude Code, which is early access and needs `CLAUDE_CODE_ENABLE_FUNCTION_HOOKS=1`. When Claude reads a file in the system's code (`legacy/<system>/`, followed through a symlink), what the analysis already established about that file is attached as context only the model sees:

- the map's callers, callees and data stores
- the business flows through the file
- the rules in `BUSINESS_RULES.md` that cite it
- any rule a reviewer disputed
- whether the file has already been transformed

If the read covered only a window of the file, the rules are narrowed to the lines just read. The `xray` option is on by default.